**Q: I was going through the Questrade MCP server's tools for Claude, and it looked like watchlists, custom indexes and flows each have the same create, edit and get trio. Is that correct?**

Not quite. The Questrade MCP server, which connects Claude to a Questrade brokerage account, lists three tools for each of these groups in the Claude marketplace, but the flow tools break the pattern.

- Watchlists: `create_watchlist`, `edit_watchlist`, `get_watchlist`
- Custom indexes: `create_custom_index`, `edit_custom_index`, `get_custom_index`
- Flows: `create_flow`, `get_flow`, `get_flow_history`

Watchlists and custom indexes each have a create, an edit and a get tool. Flows have one create tool and two get tools, with `get_flow_history` as the third, and no edit tool for flows appears in the list.